**Q: I see constants like `.opus5` in Claude for Foundation Models. What do they map to, and how do newly released models show up in my Swift code?**

Those constants belong to `ClaudeModel`, the type that identifies a model in this beta package for Apple's Foundation Models framework. Their names mirror API model IDs, so `.opus5` is `claude-opus-5`. Each constant also carries its model's capabilities, such as the effort levels it accepts and whether it takes image input. New models arrive as new constants in package releases. To see the current list, check `ClaudeModel` in Xcode. When an ID has no constant, you can construct a `ClaudeModel` yourself with explicit capabilities.